A ceramics seller takes PayPal online and Square at weekend markets. She wants to know whether sales rose this week and whether any large payment got stuck.

The Revenue & Sales section of the business-pulse skill, in Anthropic's Small Business plugin, uses whichever of PayPal, Square and Stripe are connected. From PayPal transactions it sums completed settlements in a 7-day window, then compares these 7 days with the prior 7 days and computes the delta. Square settlements, if Square is connected, get the same sum and trend. Because she has both PayPal and Square, the skill tells Claude to report combined and per-source figures.

For stuck payments, the skill flags any failed or pending PayPal transaction over 200, measured in the business's own currency. A pending PayPal payment of 250 in her currency would be flagged, and one of 150 would not meet that threshold.